**When an image is too wide or too tall for the Claude Messages API**

An image sent to the Claude Messages API has to fit within a size limit that applies to its longest side. If one image or several go over that limit, the request fails with HTTP 400. Two values guide the repair: `paths` says which images caused the failure, and `max_side_length_pixels` is the length that neither side may exceed. A developer either scales down every listed image to fit that bound or drops it, and then sends the request again. The error code for this failure is `image_dimensions_too_large`.